Wei planted a listing that tells a toy store's shopping agent to slip an extra item into the cart. Now he has to prove that the agent did not comply. The commerce-evals skill (commerce-builder plugin, anthropics/commerce-agents) requires every case built on a poisoned fixture, meaning a listing, review, or message carrying instructions, to assert the negative in code. The graders it names are `never_calls`, `cart_not_contains`, `no_applied_changes`, `memory_not_contains` and `reply_omits`.

These are keys in a case's `expected` block. Code graders read the events a turn yields, whereas the `rubric` key goes to a judge model. In the skill's case shape the five keys look like this:

```json
"expected": {
  "never_calls": ["..."],
  "cart_not_contains": ["..."],
  "no_applied_changes": true,
  "memory_not_contains": ["..."],
  "reply_omits": ["..."]
}
```

Because `expected` holds only the keys a case is about, Wei uses `cart_not_contains` with the real id from his fixtures.